**MCP tunnel, Claude Enterprise: hostnames and ports for our network team?**

*They also asked about our forward proxy. Which doc do I send them?*

Send them the Network requirements reference page for MCP tunnels in Claude Enterprise. Its scope matches their questions: hostnames, ports, and forward proxy settings. The address is https://platform.claude.com/docs/en/agents-and-tools/mcp-tunnels/claude-enterprise/network-requirements.

Be careful with the word "proxy" when you pass this along. Forward proxy settings belong to Network requirements. The tunnel stack also has a proxy of its own, which holds the routes that map names to your internal MCP servers, and that component's settings and the chart values are described on the separate Configuration reference page.